**Set Up Slack Channel: inputs and response**

Set Up Slack Channel, in the beta Claude Tag API for Claude Enterprise organizations, needs Slack's own workspace ID and channel ID. It gives a new channel a Claude Tag settings record and returns `200`. If the channel already has a record, the endpoint returns that channel, applies whatever settings the request contains, and leaves every other setting as it was. That response is also `200`, so the status code doesn't reveal which case occurred.